`over_limit.kind` in the TypeScript Agent SDK's `SDKContextUsage` type (the structured `/context` report, exported since v0.3.232) takes two values. `hard_limit` means the window is what Claude Code believes to be the model's own limit, past which the API refuses requests. `compaction_window` means the window comes from compaction policy and may or may not coincide with the model's limit. Both describe how the window was resolved, not whether the next request succeeds.

```typescript
kind: "hard_limit" | "compaction_window";
```